**A 400 from sending two beta headers to the memory endpoints**

A 400 comes back when one Claude Managed Agents request sends `managed-agents-2026-04-01` and `agent-memory-2026-07-22` together. This is a risk for curl users, because the `ant` CLI and the SDKs handle the swap on their own. The fix in curl is to substitute one value for the other rather than add a second. Session calls, including the one that attaches a memory store (a persistent collection of text documents) to a session, stay on `managed-agents-2026-04-01`. Requests to `/v1/memory_stores` and anything beneath it use `anthropic-beta: agent-memory-2026-07-22` instead.